**We run `web_fetch_20260318` with `response_inclusion` set to `"excluded"`, and some responses still contain complete fetch results. Why is the setting ignored sometimes?**

It isn't being ignored. On the Claude API's web fetch tool, exclusion applies only to results consumed by a code execution call that completed in the same response. Two kinds of result always come back in full, whatever the setting:

- results of direct calls, where Claude called web fetch itself rather than from code
- results from code execution calls that paused before finishing

The API keeps these so you can send them back in your next request. Write your response handling to expect full `web_fetch_tool_result` blocks even when `"excluded"` is set.